After a theater's season closes, its stage-management tool tidies up dozens of agent sessions that hold cue sheets. The developer needs to tell the crew how long anything left behind can still be rescued.

The theater runs self-hosted Claude Managed Agents on Docker Compose, where each session's files live in a volume that the stack removes, contents included, on a schedule set by the session's state. Archiving a session leads to removal within about 1 hour. Deleting one leads to removal within about 2 hours. A session that is simply idle, with no tool call waiting, loses its volume 7 days after its last turn.

One case departs from the archive rule. A session that ended by a failure also keeps its volume until 7 days after its last turn, even if it is archived. Cue sheets worth keeping should be copied out before a healthy session is archived or deleted.